When Anthropic preserves content for safety reasons outside an organization's customer-managed encryption key (CMEK), the action shows up as its own `cmek_preserve` event, on the Compliance API feed that also carries records of human views. The link between keys and that record goes further, because attaching a customer-managed key can switch the recording on. Having such a key is still not a prerequisite for Access Transparency.